**Need the YAML nesting for the opening message in Field monitor's deployment. Is `content` just a string?**

In this template `content` is a list holding a text block. The Field monitor deployment for Claude Managed Agents starts each run with `initial_events`, which contains one event of `type: user.message`:

```yaml
initial_events:
  - type: user.message
    content:
      - type: text
        text: |-
          Run your scan for the past 7 days and write this week's digest.
```

There are two lists to indent correctly: the events under `initial_events`, and the blocks under `content`. The block has `type: text`, and its `text` field carries the sentence the agent receives when the weekly run begins. To reword the kickoff request, edit that `text` value.